**Wrong organization or missing option: two different fixes**

Two problems can stall a Google Cloud bucket connection for Enterprise Frontier Safeguards (EFS, in beta). On Claude Models on Google Cloud (Anthropic managed), a provider question or an unfilled project number signals the wrong organization: reopen the Claude Console from the project whose organization will use the bucket. Selecting **Google Cloud Storage** is normal on Claude Platform. A **Not available yet** label on that option, or an absent or unavailable button, goes to your Anthropic account team. The button sits on the Data retention page, platform.claude.com/data-controls/retention, under **Organization**, and reads **Connect storage**.